An image can be embedded directly in a deployment's initial user message by giving its encoded content together with its MIME type, for instance "image/jpeg", "image/webp", "image/gif" or "image/png". In the `anthropic_beta_deployment` resource of the Anthropic Terraform provider, the type goes in `media_type` and the Base64-encoded content goes in `data`. Both strings belong to the nested attribute `initial_events.user_message.content.image.source.base64`.

```terraform
source = {
  base64 = {
    media_type = "image/jpeg"
    data       = "<base64-encoded image data>"
  }
}
```